**Is it pointless to send 4K screenshots of our dashboards as ordinary image blocks instead of 1080p? Someone told me Claude flattens both to the same size.**

That holds for the standard tier only, meaning models other than Claude 4.7 and later, such as Claude Haiku 4.5. There, 3840x2160 px and 1920x1080 px both become 1456x819 px and use 1,560 visual tokens. A 2000x1500 px image becomes 1269x952 px at 1,564 tokens.

On the high-resolution tier (Claude 4.7 and later, including Claude Opus 5.6) the sizes differ. A 1920x1080 px image passes through untouched at 2,691 tokens, as does 2000x1500 px at 3,888 tokens. The 4K image is reduced to 2576x1449 px and uses 4,784 tokens, the most that this tier allows per image.